**Q: I was planning to put the SDK Key and Secret in my Unity project and build the token there. That's the normal setup for Zoom Video SDK, right?**

Not according to the Video SDK Unity 5-Minute Preflight Runbook in the partner-built Zoom plugin in Anthropic's knowledge-work-plugins repository. It says the Video SDK app credentials, the SDK Key and Secret, are stored server-side. The session token is a JWT (JSON Web Token) generated by your backend, which the Unity client then uses when joining. The third requirement is that the session fields are resolved before the join: `sessionName`, `userName` and the role type. The runbook treats all three items as required credentials to confirm before deeper debugging.